A refresh of a saved claude.ai sign-in does not stop a Claude Code mod's handle for that sign-in from working. The handle stays usable across the refresh, which was an improvement delivered in Claude Code 2.1.333 on November 30, 2026. The mod API call that the release improved in this way was `$.session.authorize()`.